**Q: Plugin install preference changed. Whole org or one group? How do I tell from the Compliance API?**

Check `group_id` on the `plugin_installation_preference_updated` activity, which GET `/v1/compliance/activities` returns when an org admin changed a plugin's installation preference. For a group-level override, `group_id` holds the tagged ID of the group and `group_name` holds the group's name. For an org-level change, `group_id` is null.

A report can therefore sort these activities by scope: a populated `group_id` marks an override for that group, and a null one marks a change at the organization level. Both `group_id` and `group_name` are optional, nullable strings, so read them defensively.